When Claude single sign-on runs through PingOne, the SAML attribute `email` should take its value from the PingOne attribute called Email Address. An admin sets this while configuring SAML in the PingOne application created for Claude. The place to link the two attributes is the application's Attribute Mappings.